# Troubleshooting: A Consent Dialog Appears When Installing a Local MCP Server

**Symptom.** A Model Context Protocol (MCP) client asks for approval and displays a command before a one-click installation of a local MCP server.

**Cause.** This is the behavior called for by SEP-1024 (created 2025-07-22, Final status), an MCP proposal that made consent dialogs mandatory for clients with one-click local server configuration. It cited Visual Studio Code, which implemented consent dialogs, and Cursor, which supported one for one-click local MCP server installation, as clients that had already addressed the risk.

**Is the server broken or incompatible?** The dialog does not indicate that. SEP-1024 added requirements for clients and left the core MCP protocol and wire format as they were, so existing servers are unchanged and there are no protocol-level backward compatibility issues.

**Why do servers installed earlier still run without this step?** Only new installation flows require the consent mechanisms. Servers that are already installed keep working normally.

**Why accept the extra step?** The proposal acknowledged that a dialog adds friction to server configuration. It accepted that cost as a balance between security and usability, because the dialog prevents potential breaches from commands that execute silently.

**The link came from a repository or documentation page. Is reading the command still needed?** Yes. Attackers can embed harmful commands in MCP server configurations and distribute them through legitimate channels such as repositories, documentation and social media. SEP-1024 also warned that users become comfortable executing commands labeled as "MCP servers" without proper scrutiny.

**Resolution.** Read the displayed command, then approve or cancel. For authoritative requirements, consult the current MCP specification and its changelog.